Before a protocol drafted with Anthropic's clinical-trial-protocol skill is implemented, it needs approval from an Institutional Review Board (IRB). It also needs a biostatistician to review and validate the sample size, a clinical expert to review all content, legal/compliance review, and FDA feedback through a Pre-Submission or the IND/IDE (Investigational New Drug/Investigational Device Exemption) route. These requirements make up the example DRAFT disclaimer shown at the end of the skill's Step 4, which calls the protocol "preliminary". The skill is in the anthropics/life-sciences repository.